**Lab notes: comparing Claude models on one evaluation set**

The team wants to run the same 5,000 test cases against Claude Opus 5.5 (`claude-opus-5-5`), Claude Sonnet 5.5 (`claude-sonnet-5-5`) and Claude Haiku 5.5 (`claude-haiku-5-5`). Nobody needs the answers immediately, so the plan uses the Message Batches API, which handles Messages API requests asynchronously at 50 percent of standard prices. We checked three things before starting.

**Model choice.** Batch processing is open to every Claude model, so all three candidates qualify, and adding a fourth would not force a different method. We will submit one batch per model. At 5,000 short requests each, the batches sit well inside the cap of 100,000 requests or 256 MB, whichever is reached first.

**Platform choice.** The evaluation can run on the Claude API, on Claude Platform on AWS, or on Claude Models on Google Cloud (Anthropic managed). Each of the three accepts batched Messages API requests with all models, so the platform does not narrow the list of models we can compare.

**Kind of workload.** Batching covers the Messages API and does not extend to Managed Agents. One colleague proposed including a set of tasks that currently run on Managed Agents. Those tasks cannot be submitted for batch processing on any platform, so they stay out of this experiment and will be evaluated separately.

**One adjustment.** Our interactive test harness sets `stream`, which batches do not support. The batch version of each request drops it. The other unsupported parameters are `speed`, `fallbacks`, `server_timeout_minutes` and `max_tokens: 0`, and async tools are unavailable as well. Our test cases use none of these.